**Choosing between the tool runner and your own streaming loop**

Needing streamed output is not by itself a reason to write a tool loop by hand, because the beta tool runner in the Claude API's Python SDK accepts `stream=True`. The manual loop is reserved for applications that skip the runner and still require token-by-token output with tools. Those applications mark each of their own tools with `eager_input_streaming: True` and must then validate inputs themselves.

```python
for tool in tools:  # user-defined tools
    tool["eager_input_streaming"] = True

with client.messages.stream(
    model="claude-opus-5-6", max_tokens=64000, tools=tools, messages=messages
) as stream:
    for event in stream:
        if event.type == "input_json":
            print(event.partial_json, end="", flush=True)
```